Some Zoom REST API endpoints answer with 204 No Content, which leaves no body to parse as JSON. The Python example in the partner-built Zoom plugin's authentication-flows guide handles this by parsing only when content is present and returning None otherwise:

```python
return response.json() if response.content else None
```

In Node.js the test is on the status code, and a 204 produces null. Both checks sit at the end of `ZoomS2SAuth.request`, the method that sends authenticated API calls.